Full host system access can be handed to a sandboxed process through a single socket path: permitting `/var/run/docker.sock` exposes the Docker API, which bypasses sandbox isolation. In the Python Agent SDK, such paths are listed in `allowUnixSockets`, a macOS-only key of the sandbox's network configuration. A socket can lead to a system service that reaches beyond the sandbox, so add a path only when it is strictly necessary and you know its security implications.